**Authentication approaches for Claude Desktop on 3P with Amazon Bedrock**

Claude Desktop on 3P offers IT administrators five routes to Claude models on Amazon Bedrock: a bearer token, in-app AWS sign-in, a named AWS profile, identity provider sign-in, or the gateway provider used instead of the Amazon Bedrock provider. Two questions decide among them. The first is whether end users already work with AWS. The second is whether the organization needs per-user identity in CloudTrail, which a shared bearer token does not give.